**Q: I figured the Enterprise Admin Console connection would wipe out the model names in our old Claude Code managed settings. Can I just leave them there?**

The connection doesn't clear them. Three settings in the computer's managed settings persist beside your console settings: `model`, `fallbackModel`, and `modelOverrides`. Check which provider their model names belong to. If they're for a different provider than the one on your console's **Connection** page, remove them from the managed settings. For example, a team whose connection uses Microsoft Foundry should delete Bedrock model names left in any of the three.